The `litigation-legal` plugin in Anthropic's anthropics/claude-for-legal repository has several features that reference Gmail and scheduled-tasks integrations. These integrations require MCP (Model Context Protocol) servers configured in the user's environment, and they are not bundled with the plugin. The plugin runs end-to-end without either one, writing its outputs to files for manual sending. No automatic scheduling is shipped, so the README advises setting a recurring calendar reminder to invoke weekly commands.